**The thread `usage` field as the source of per-run totals**

`usage` (`Usage` in C# and Go) holds the token counts of a session thread in Claude Managed Agents (beta). For one workflow run, the execution of an agent-written program, sum those counts over the threads that carry the run's `workflow_run_id`, and pass over threads that have no `usage`. Page through the whole thread list by sending each `next_page` back as `page` until it is `null` or missing. Archived threads, with status `terminated`, are listed, so finished runs add up too. A sum of `list_cost` is a different figure: it omits session runtime, and each value is rounded separately.